**Auto mode keeps blocking normal internal stuff at my company. Where do I tell Claude Code what's ours?**

Use the `autoMode` settings block. Claude Code's auto mode sends tool calls through a classifier that blocks actions it judges irreversible, destructive, or aimed outside your environment. The `autoMode` block tells that classifier which repos, buckets, and domains your organization trusts, so routine internal operations stop getting blocked.

It's the right home for rules that apply across projects, such as your trusted infrastructure or organization-wide deny rules. Put it in `~/.claude/settings.json` for yourself, in managed settings for every developer, or in inline JSON through the `--settings` flag or Agent SDK. The classifier doesn't read it from a repo's `.claude/settings.json` or `.claude/settings.local.json`.